**How do I register a URL in Python so Anthropic tells us when an encryption key breaks or recovers?**

Create an organization webhook endpoint (beta on the Claude API) with the Anthropic Python SDK and an Admin API key in `ANTHROPIC_API_KEY`:

```python
import anthropic

client = anthropic.Anthropic()

endpoint = client.beta.organization.webhooks.create(
    url="https://example.com/anthropic-webhooks",
    name="Key alerts",
    enabled_events=[
        "external_key.failed",
        "external_key.recovered",
    ],
)

print(endpoint.id)
```

`enabled_events` holds the event types you want delivered. The response contains the new endpoint together with its `signing_secret`, which you use to verify deliveries, so save it.

You can also list `user_profile.enforcement_action_opened` and `user_profile.enforcement_action_resolved`, but Anthropic doesn't send those two events.